**InvokeModel, Mantle, and Converse for auto mode's review**

Amazon Bedrock's InvokeModel API and its Mantle endpoint are the two destinations that preserve the server-side classifier review of Claude Code's auto mode. The choice matters for an LLM gateway that accepts requests in the Anthropic Messages format and forwards them to Amazon Bedrock. Such a gateway has to send the requests to one of those two. Bedrock's Converse API doesn't support the review, so forwarding through Converse gives it up.